**Q: Quick rundown, please. What can Claude Code actually do?**

Claude Code, the coding assistant that runs in your command line, comes with four kinds of capability for a development workflow:

- **File operations:** it searches, reads and edits files in your project.
- **Terminal access:** it runs commands directly from the conversation.
- **Web access:** it searches documentation, fetches code examples and more.
- **MCP server support:** you can connect MCP servers, which add further tools.

The fourth item is the way to go beyond the first three. Connecting an MCP server gives Claude Code specialized tools for databases, APIs or any other services you work with.